Repeating a delete can yield a refusal for a project that no longer exists. If one Claude Compliance API call removes a project in the new projects experience and a later call targets the same project, the later call may be refused with a 403 although nothing is left to delete. A client should not conclude that the project remains when it sees either the 403 without an error code or the 403 coded `organization_compliance_restricted`.